**Error, warning, permission and cost labels in Claude Code's screen reader mode**

Five labels in Claude Code's opt-in screen reader mode mark problems, prompts and costs. The screen reader announces each one at the start of its message.

| Label | Meaning |
| :- | :- |
| `tool error:` | A tool that failed |
| `error:` | A conversation error, such as a failed API request |
| `warning:` | A Claude Code warning, such as a switch to a fallback model |
| `Permission Required:` | A permission prompt waiting for your answer |
| `Cost:` | The session cost summary at exit, if your account shows costs |